**Keywords that reveal which Zoom product a query concerns**

To tell Zoom products apart, the Zoom plugin's sample router matches keywords against the lowercased query:

- Custom meeting UI: 'zoom meeting', 'custom ui', 'component view', 'embed meeting'
- Custom video: 'video sdk', 'custom video session', 'peer-video-state-change'
- REST: 'rest api', '/v2/', 'create meeting', 'list users', 's2s oauth'
- Webhooks: 'webhook', 'x-zm-signature', 'event subscription', 'crc'
- OAuth: 'oauth', 'pkce', 'token refresh', 'account_credentials'
- MCP: 'zoom mcp', 'agentic retrieval', 'tools/list', 'semantic meeting search'

The matching is done by `detectSignals`, part of the minimal TypeScript code in the `zoom-general` skill. One of its lines reads:

```ts
webhooks: hasAny(q, ['webhook', 'x-zm-signature', 'event subscription', 'crc']),
```